Git for Windows is needed by some Code sessions in Claude Desktop for Claude for Government: those that use a Git worktree. Hooks written for Bash need it as well. Claude Desktop versions earlier than 2.9939.2 require it for every Code session. On those earlier versions, administrators either install Git on the devices whose users will work in Code, or turn **Code in Claude Desktop** off under Product availability so that users are not prompted to install Git.